**Q: I've been a mobile engineer for years. Would a company like DoorDash expect me to stay in my lane now that AI agents write so much code?**

DoorDash encourages the reverse, according to co-founder Andy Fang. In his Office Hours conversation with Boris Cherny, he said a team doesn't necessarily need everybody to be a domain expert and that people should be encouraged to be as fluid across the codebase as possible. He singled out mobile engineers: DoorDash encourages a lot of them to try to be more full stack. Fang said that move was a lot more accessible at the time of the conversation than it had been even a year earlier.